While reviewing a colleague's code for an audio-analysis service, Hannah sees a setting about where unprocessed audio and video data is held in memory. She wants to know how many options exist and how each is spelled, so she can check the line for a typo.

The setting's type is `ZoomVideoSDKRawDataMemoryMode`, an enum in the Zoom Video SDK for Linux. As documented in the Zoom plugin of Anthropic's knowledge-work-plugins repository, it offers exactly two memory modes for raw data, stack and heap:

```cpp
enum ZoomVideoSDKRawDataMemoryMode {
    ZoomVideoSDKRawDataMemoryModeStack,
    ZoomVideoSDKRawDataMemoryModeHeap
};
```

`ZoomVideoSDKRawDataMemoryModeStack` names the stack mode and `ZoomVideoSDKRawDataMemoryModeHeap` names the heap mode. Hannah should check one spelling detail: the words `Stack` and `Heap` attach directly to the enum name with no underscore, unlike values such as `ZoomVideoSDKResolution_720P` in the SDK's resolution enum.